Halfway through cleaning up an old setup, the developer of a wine-pairing tool deletes three of five Anthropic identity variables and goes home. The next morning the terminal command halts with an error, though the Google login and project are correct.

Leftover Anthropic credentials can stop the `ant` CLI when it's used with Claude Models on Google Cloud (Anthropic managed). One example is having only some of the federation variables set: `ANTHROPIC_FEDERATION_RULE_ID`, `ANTHROPIC_ORGANIZATION_ID`, `ANTHROPIC_SERVICE_ACCOUNT_ID`, `ANTHROPIC_IDENTITY_TOKEN`, and `ANTHROPIC_IDENTITY_TOKEN_FILE`. Another is naming a configuration profile, through `--profile` or `ANTHROPIC_PROFILE`, that doesn't exist.

Restoring the deleted variables is the wrong repair, since the CLI can then use them instead of the Google Cloud settings. Remove the remaining ones, along with any profile, API key, or authentication token. When more than one credential is set, the CLI prints a note naming the one it uses.